A team on Claude Platform that leaves **Safety Case and Transcript storage** without a bucket has one way to receive Safety Cases: its organization needs access to the Safety Cases API. This applies to Enterprise Frontier Safeguards, a beta feature. When Anthropic isn't copying Safety Cases or Transcripts (readable prompt and response copies) into the customer's storage, the label for that state is **Not copied to your storage**.